**Where is (0, 0) in the coordinates Claude returns?**

*Fun one: I drew the boxes Claude gave me and they all looked flipped top to bottom. I come from a math background, so I put the origin at the bottom-left with y going up. Did I get that wrong?*

You did, and that would explain the flip. Coordinates from the Claude API use the standard image convention. The origin `(0, 0)` sits at the image's top-left corner, x grows as you move right, and y grows as you move down. A larger y therefore means lower on the picture. In a box requested as `[x1, y1, x2, y2]` with top-left and bottom-right corners, `y1` is the upper edge and `y2` is the lower edge.